An online bookshop submits message batches to write product blurbs, and a Go reporting job prints the ID of every batch. The report shows only the first handful, so the developer is about to write page-tracking logic by hand.

List endpoints are paginated, and the `.ListAutoPaging()` methods of the Anthropic Go SDK walk through items on all pages. The returned iterator fetches further pages automatically when it needs them.

```go
iter := client.Messages.Batches.ListAutoPaging(context.TODO(), anthropic.MessageBatchListParams{
	Limit: anthropic.Int(20),
})
for iter.Next() {
	messageBatch := iter.Current()
	fmt.Println(messageBatch.ID)
}
if err := iter.Err(); err != nil {
	panic(err.Error())
}
```

`iter.Next()` advances the loop and `iter.Current()` returns the current batch. The call that creates the iterator returns no error value, so the job checks `iter.Err()` once the loop has ended.